**Q: My analysis subagent keeps suggesting edits to parts of my Claude app I said were untouchable, and it chases accuracy when I wanted lower latency. What am I forgetting?**

Probably the framing inputs. Besides train-split traces and scores, the analyzer subagent in an eval hill-climbing round needs three things to aim its proposal: the current version of the artifact being iterated on, the scope and off-limits list agreed with the user, and the metric this particular round is targeting. The off-limits list addresses your first problem and the target metric your second. In round 1, the target is the goal agreed before the loop started, handed over together with the guardrail metrics, the ones that must hold while the target moves.